Suppose a web automation agent runs on Claude Mythos 5 through the Claude API and its team plans a move to Amazon Bedrock (bedrock-runtime). The model choice needs a second look, because that platform's Messages API lists only the 5.1 and 5.2 versions of Claude Mythos for operating webpages. Claude Mythos 5 isn't included. Staying in the same family means switching to Claude Mythos 5.1 or Claude Mythos 5.2, both of which work there with the browser use tool (`browser_toolset_20260801`).